**Is the attorneys' role finished once reference summaries exist?**

*Our lawyers wrote the reference summaries, and Claude grades the outputs automatically. Can I release the lawyers from the project now?*

Consider keeping them for one more step. LLM-based grading, in which an LLM such as Claude scores generated summaries against a rubric, handles factors like accuracy, completeness and coherence, and you can tailor the rubric to your needs.

Legal experts can also evaluate the generated summaries themselves, in addition to writing the references. Human evaluation is expensive and time-consuming at scale, so it is often done on just a few summaries as a validation check before deploying to production. Asking your lawyers to review a small sample before launch fits that pattern and avoids having them read the whole test set.